**Shouldn't an OAuth profile include my app's `client_id`?**

*Every OAuth setup I've built needs a client ID, so I was about to add one to the profile for my Linked billing agent sandbox.*

Leave it out here. When the profile has a `client_id`, the Anthropic SDK expects a refresh token in the file and refreshes the token itself. A sandbox should never hold the refresh token, because refreshing is your back end's job. The whole profile, saved as `configs/customer.json` inside the sandbox's configuration directory, is:

```json
{
  "version": "1.0",
  "authentication": {
    "type": "user_oauth"
  }
}
```

The customer's access token lives separately, in `credentials/customer.json`. This applies to Linked billing under Claude Platform OAuth, a Beta Service.